# What a Claude Code transcript records and how long it lasts

The `~/.claude` directory holds two kinds of material. One is the configuration you author, such as settings and skills. The other is data that Claude Code writes on its own while sessions run, and those files are plaintext.

The central piece of that data is the transcript, the on-disk record of a conversation. Each session's transcript lives at:

```
~/.claude/projects/<project>/<session>.jsonl
```

It contains the messages, tool calls and tool results of the session. Anything that passes through a tool ends up there, so the contents of a file Claude read, the output of a command it ran and text you pasted are all written to disk.

The record goes beyond what appears in the conversation. A transcript can also hold what Claude Code sends the model together with your messages: the system prompt, the tool definitions, the request parameters, and the instruction files it loaded, such as CLAUDE.md.

Subagents have transcripts of their own, in the same format, under `projects/<project>/<session>/subagents/`. They are removed with the parent session's transcript when it ages out.

Aging out is controlled by the `cleanupPeriodDays` setting. Claude Code deletes transcripts, file history, plans, debug logs, caches and similar session data once they are older than that number of days, as long as it can safely determine the retention period. The default is 30 days and the smallest accepted value is 1. A value of `0` fails with a validation error. The same age cutoff decides when orphaned worktrees are removed automatically. Transcripts from Claude Desktop's Code tab and from Cowork follow separate retention rules.